**Get Connector Usage, Get Skill Usage and Get Plugin Usage (Claude API)**

Get Connector Usage, Get Skill Usage and Get Plugin Usage are organization analytics endpoints in the beta Claude API reference, and each covers a given day. The connector endpoint returns usage per connector and the skill endpoint returns usage per skill, both with cursor-based pagination. Get Plugin Usage reports install and invocation usage per plugin, and its description says simply that it has pagination.

```
GET /v1/organizations/analytics/connectors
GET /v1/organizations/analytics/skills
GET /v1/organizations/analytics/plugins
```